**Getting a whole Zoom meeting into an immersive layout**

Bringing other participants into a Zoom app's immersive layout is the host's job, and the host does it through `sendAppInvitationToAllParticipants`. The host is also the only person able to switch the rendering context to immersive in the first place. If an immersive context already exists, trying to start another produces an error, since the limit is one at a time. These rules belong to the Zoom Apps SDK's Layers API, as the Zoom plugin in anthropics/knowledge-work-plugins describes it; the capability is declared in `zoomSdk.config()` under this name:

```javascript
'sendAppInvitationToAllParticipants'
```